# Worked example: where was this skill used?

An administrator at a Claude Enterprise organization calls the Claude API's Get Skill Usage endpoint (`GET /v1/organizations/analytics/skills`) to learn which products see a skill's use. Part of one row follows, with illustrative numbers.

```json
{
  "chat_metrics": { "distinct_conversation_skill_used_count": 12 },
  "claude_code_metrics": { "distinct_session_skill_used_count": 30 },
  "cowork_metrics": { "distinct_session_skill_used_count": 5 },
  "office_metrics": {
    "excel": { "distinct_session_skill_used_count": 8 },
    "outlook": { "distinct_session_skill_used_count": 0 },
    "powerpoint": { "distinct_session_skill_used_count": 2 },
    "word": { "distinct_session_skill_used_count": 1 }
  },
  "chat_cowork_unified_metrics": {
    "chat": { "distinct_conversation_skill_used_count": 4 },
    "sessions": { "distinct_session_skill_used_count": 3 }
  }
}
```

Five nested objects divide the usage by product surface, and they do not all count the same unit. Chat is measured in conversations, so the skill was used in 12 distinct conversations. Claude Code and Cowork are measured in sessions, which gives 30 and 5.

Office Agent activity goes one level deeper. `office_metrics` holds `excel`, `outlook`, `powerpoint` and `word`, each with its own session count. Excel leads with 8 sessions. An Office session counts only when the skill is explicitly activated, and a skill that is merely installed or listed as available is not counted.

The final object records use while members had Chat and Cowork unified (Cowork's features inside claude.ai chat) turned on. Its `chat` part shows 4 conversations and its `sessions` part shows 3 Cowork sessions. Where Chat and Cowork unified is not available, `chat_cowork_unified_metrics` is omitted, so the same row would have four surface objects.

In date-range mode, the Office and unified counts are approximate, with a typical error under 2%, and they are null on aggregated rows where a distinct count cannot be computed.